A holding company owns a hotel brand and a restaurant brand, each with its own Claude organization linked under one parent organization. A platform engineer wants one script to label claude.ai projects across both brands and has configured it with a single credential.

For the project tag endpoints (beta), a single credential isn't enough here. Each Claude organization linked under a parent organization needs its own Admin API key. The hotel brand's projects are tagged with an Admin API key for the hotel organization, and the restaurant brand's projects with a key for the restaurant organization.

The engineer changes the configuration to hold one Admin API key per linked organization and records which organization each project ID belongs to. The script then selects the matching key before each project tag request.